The most expensive failure to catch, in the view of JetBrains CTO Vladislav Tankov, is code that runs yet returns wrong answers. For that reason he pointed to how often a model's running code also passes JetBrains's tests. In an interview Anthropic published in August 2026, he said one model did so far more often than either of the Opus models it was measured against, and that model was Claude Fable 5.